Version 0.2.45 of the Claude Agent SDK for TypeScript added support for Claude Sonnet 4.6. It also improved memory usage for shell commands that produce large output: RSS (resident set size, a measure of process memory) no longer grew unboundedly with the size of the command output. The `task_started` system message arrived in the same release.